**Hunting for a platform where 4.6 thinking budgets aren't deprecated**

*Our pipeline depends on `budget_tokens` with Claude Opus 4.6 and Claude Sonnet 4.6. Could switching providers get us off the deprecated status?*

Changing providers won't help. Extended thinking (`thinking.type: "enabled"` with `budget_tokens`) on those two models is deprecated on every platform that lists them for it: the Claude API, Amazon Bedrock (bedrock-runtime), Claude Platform on AWS, Claude Models on Google Cloud (Anthropic managed and Google managed) and Microsoft Foundry hosted on Anthropic. The remaining two, Amazon Bedrock without bedrock-runtime and Foundry hosted on Azure, don't list the 4.6 models for the feature at all. The recommended path is adaptive thinking: remove the budget, set the type to `"adaptive"`, and pick an effort level.